Aisha's director asks her for numbers showing that the Claude skill her analytics team built actually works. Anthropic's "The Complete Guide to Building Skills for Claude" offers three quantitative metrics, with the caveat that they are aspirational targets, rough benchmarks rather than precise thresholds.

First, the skill triggers on 90% of relevant queries. She runs 10-20 test queries that should trigger it and tracks how often it loads automatically versus requiring explicit invocation. Second, it completes the workflow in a target number of tool calls, which the guide writes as X. She compares the same task with and without the skill, counting tool calls and total tokens consumed. Third, there are 0 failed API calls per workflow. She monitors MCP server logs during test runs, tracking retry rates and error codes.